Sofia administers Macs for a design agency through Jamf. She deployed a Claude Desktop profile containing a key from a recent release, then realized that several Macs run an older version. A colleague who manages Windows warned her that those machines might lose their connection.

On macOS that doesn't happen. Claude Desktop doesn't see a profile key that its version doesn't recognize, and it keeps its settings.

The profile isn't inert, though, because any Claude Desktop profile or policy changes behaviors on the device. An unset `remoteFileDownloads` means `limited` for file downloads from an SSH host. If the profile leaves the local configuration in place and **Allowed egress hosts** is **Not set**, Claude Code's sandbox turns on in Code sessions where it can run, and shell commands reach no host. Sofia should still update each Mac before adding keys that its version doesn't recognize.